**How does the GitHub plugin actually hook Claude Code up to GitHub? Is it some third-party wrapper?**

No, it runs on GitHub's official MCP server. The GitHub plugin, which appears in the Claude plugin marketplace, uses that server as the link between Claude Code and GitHub's platform, and the connection is direct. Through it, you can work with GitHub's full API while staying inside Claude Code. The marketplace listing presents the plugin as a repository management tool and names creating issues, managing pull requests, reviewing code and searching repositories among the things it supports from Claude Code.